**Anthropic Java SDK 0.8.0**

Version 0.8.0 of the Anthropic Java SDK, released on 2025-03-13, consisted of one breaking change: classes were moved into subpackages and their names were shortened. No new features were listed for it. Because both package locations and class names changed, Java code written for 0.7.0 or earlier could need its imports and references updated.